Reveal Tunnel Token (`/v1/organizations/tunnels/{tunnel_id}/reveal_token`) is a deprecated Claude Admin API endpoint that returns an MCP tunnel's connection token. Integrations that already call it keep working with the `anthropic-beta: mcp-tunnels-2026-05-19` header and the `org:manage_tunnels` scope. That support lasts only for the migration window, after which the endpoint will be removed. The replacement is `/v1/tunnels` on the Claude API.